**My understanding is that ShipHero MCP only reads data, so Claude can't change anything in ShipHero. Is that right?**

No, that holds only if you authorize read-only access. The ShipHero MCP plugin for Claude also offers optional write access, and with it you can make changes from Claude. On the order side, you can create orders, update them, and manage holds and tags. For stock, you can adjust inventory, move stock and build kits. Write access also lets you create purchase orders, process returns, record shipments and add 3PL charges. All of these actions depend on granting write access, which you do by picking read-write when you authorize the connection.